`./skill.md` is the setup guide that the CLAUDE.md of the Managed Agents MCP server (TypeScript) quickstart tells Claude to read and walk the user through. Before following a checklist, Claude first asks which client the user is targeting. Claude Desktop or Claude Code leads to the stdio path. Choosing claude.ai leads to a path made of HTTP, a deployment and a connector. Claude then follows the checklist for that path.